**If a Claude Approvals classifier can add labels and post comments, doesn't that mean its session has write access to GitHub?**

No. The session behind a custom (`repo/`) classifier has read-only GitHub access. Some entries you can list under `tools` in `def.yml` do write, such as `comment`, `labels`, and `reviewers`. For those, the run records what it asks for, and Approvals can carry the request out after the run ends.

The result on GitHub is still real. A label added this way is an ordinary label on the pull request, so don't grant `labels` where a label gates a merge, a deploy, or a workflow. Text written by the pull request's author can steer how a run uses its tools. Claude Approvals is in public beta on Team and Enterprise plans.